**Q: In one MCP tool I gave two parameters the `x-mcp-header` values "Region" and "region". Different case, so they count as different, don't they?**

They count as duplicates. The `x-mcp-header` property mirrors a tool parameter into an `Mcp-Param-{name}` HTTP header on the Streamable HTTP transport, and the Model Context Protocol (MCP) specification version 2026-07-28 requires each value to be case-insensitively unique among all `x-mcp-header` values in the tool's `inputSchema`.

A value also MUST NOT be empty, MUST match HTTP field-name token syntax (`1*tchar`, RFC 9110 Section 5.1), and MUST NOT contain control characters, including carriage return (`\r`) or line feed (`\n`). Streamable HTTP clients MUST reject a tool definition that violates these rules.